# How to defer tools with tool search in the Anthropic Python SDK

Tool search in the Claude API, available on Claude 4.5 and later models, keeps most tool definitions out of Claude's context window until a search finds them. These steps set it up for `claude-opus-5-6`.

1. **Add a search tool.** Use type `tool_search_tool_bm25_20251119` with name `tool_search_tool_bm25`, or type `tool_search_tool_regex_20251119` with name `tool_search_tool_regex`. Never give this entry `defer_loading: true`.
2. **Leave your busiest tools alone.** The 3–5 tools used most often should stay non-deferred. A tool without `defer_loading` enters context immediately, so Claude can call it with no search step.
3. **Flag the rest.** Put `defer_loading` next to `name`, `description` and `input_schema`. A flagged tool loads only once Claude discovers it by searching.
4. **Write searchable text.** Either variant looks at four things: tool names, descriptions, argument names and argument descriptions.
5. **Send everything, every time.** Deferred definitions still go in `tools` in full on each request.

```python
client = anthropic.Anthropic()

response = client.messages.create(
    model="claude-opus-5-6",
    max_tokens=2048,
    messages=[{"role": "user", "content": "What is the weather in San Francisco?"}],
    tools=[
        {"type": "tool_search_tool_bm25_20251119", "name": "tool_search_tool_bm25"},
        {
            "name": "get_weather",
            "description": "Get current weather for a location",
            "input_schema": {
                "type": "object",
                "properties": {
                    "location": {"type": "string"},
                    "unit": {"type": "string", "enum": ["celsius", "fahrenheit"]},
                },
                "required": ["location"],
            },
            "defer_loading": True,
        },
    ],
)
```

Step 5 follows from what the flag does. It governs the context window and has no bearing on what you transmit. The API needs each definition on the server to run the search and to expand `tool_reference` blocks, the pointers to discovered tools, into full definitions.